**`org_creation_blocked` in the Compliance API activity feed**

`org_creation_blocked` is an activity type returned by Anthropic's Compliance API at `GET /v1/compliance/activities`. Despite its name, it covers both turning a restriction on and turning it off, and the optional `reason` field (a string or null) tells the two apart. A `reason` of "blocked" means the organization started preventing users whose email address is at one of its verified domains from creating new organizations. A `reason` of "unblocked" means the organization stopped preventing it.

```json
{ "type": "org_creation_blocked", "reason": "blocked" }
```

The example shows only these two fields of the activity.